Every member of a Claude Enterprise organization who used a connector has to connect again once that connector is removed. For an MCP server reached through an MCP tunnel, a single wrong OAuth value can trigger this, because removing and re-adding the connector is how such a value gets corrected. The values in question are those of **Tunnel OAuth configuration**, the connector setting that holds the sign-in URLs. They can't be changed after an Owner adds the connector, so verify them before the handover.